Copying answers out of the Claude mobile app into a notes file was how one solo developer tried to work out what instructions Claude Sonnet 5 receives there. She is building a trivia-night host for pubs, likes the tone of the app's replies, and hoped to reverse-engineer the wording from dozens of samples.

The guesswork is unnecessary, because Anthropic publishes that text. A system prompt is the set of standing instructions that a model is given for a conversation. The one that Claude Sonnet 5 uses on claude.ai and in the Claude apps is available in the Claude Platform release notes:

https://platform.claude.com/docs/en/release-notes/system-prompts/claude-sonnet-5

She can open the address and read the instructions directly. The page is specific to Claude Sonnet 5 (model ID `claude-sonnet-5`) and to those consumer surfaces. Claude Sonnet 5 is a legacy model that is still available; Claude Sonnet 5.6 is the current Sonnet model.